**I'm building a script that lists the tags worth reporting on for chats. Which key and field do I need?**

Call List Project Tag Keys with an Enterprise Admin API key that has the `read:project_tags` scope. For each tag, check `allow_on_chats_and_sessions`: members can add that tag to chats and sessions if the field is `true`. The Java and PHP SDKs name the field `allowOnChatsAndSessions`, and the C# and Go SDKs name it `AllowOnChatsAndSessions`.

The tags where it's `true` are the candidates for chat-level reporting in Claude Platform's usage and cost analytics API (beta, header `analytics-usage-cost-2026-08-24`). There, you reach chat and session tags through `claude_apps`, for example with `group_by[]=tags.claude_apps[cost_code]` to get one row for each value of the tag.